Hana, a café owner, wrote her menu page in HTML and pasted text into it from an old document. When she asks Claude Code to publish it as an artifact, the publish is refused because the file contains the replacement character `U+FFFD`, sitting where the é in "crème brûlée" used to be.

Usually a refusal like this, or the related one saying the file is not valid UTF-8 text, needs no action, because Claude rewrites the file and publishes again. For a file that someone wrote or exported personally, as Hana did, the steps are to save it again as UTF-8 and to replace each `U+FFFD` with the character that an earlier edit, paste, or conversion lost. The Artifact tool result gives the line and column of the first position to fix, so she starts there, restores the é, and asks Claude to publish again.